# Worked Example: Resuming a Claude Code Session With a Budget

Priya has a Claude Code session with the ID `abc123`. She wants to run a follow-up in print mode (`-p`, which runs a query and exits), under a different session ID, with a spending cap and full visibility into subagents.

```bash
claude -p "Finish this PR" \
  --resume abc123 --fork-session \
  --max-budget-usd 5.00 \
  --output-format stream-json --verbose \
  --forward-subagent-text
```

**The session ID.** `--fork-session` makes Claude Code create a new session ID when resuming rather than reusing `abc123`. It is used with `--resume`, as here, or with `--continue`.

**The budget.** `--max-budget-usd` is print mode only. Totals restored from earlier runs on a return through `--resume` or `--continue` don't count toward the cap, so what Priya spent before is left out of the 5.00. The cap is measured against a client-side estimate that can differ from her bill, and spend can pass it.

**At the cap.** On v2.1.217 or later, once spend reaches the amount, a further subagent spawn fails with `Budget limit reached`, and Claude Code stops any background subagents still running.

**The transcripts.** `--forward-subagent-text` sends subagent text and thinking blocks as `assistant` and `user` messages with `parent_tool_use_id` set, so Priya can reconstruct what each subagent did. Without the flag, those blocks are omitted for a foreground subagent. It requires v2.1.211 or later, `--print`, and `--output-format stream-json`. She could get the same behavior from the `CLAUDE_CODE_FORWARD_SUBAGENT_TEXT` environment variable.